**Turning a working session into something reusable**

Someone who has just guided an agent through a real job, explaining background, correcting its approach and stating preferences along the way, already holds the ingredients of a skill. The remaining step is to pull the reusable pattern out of that conversation. In Agent Skills authoring, this approach is known as extracting a skill from a hands-on task, and it begins with finishing genuine work in dialogue with the agent.